A founder working out how to design a company around AI from its very first day is one of the readers Anthropic had in mind for its startup best practices. An early operator who helps such a founder reach that goal is the other. The best practices written for them are collected in Anthropic's May 2026 guide, "The founder's playbook."